The tunnel stack is the pair of components you run inside your network for MCP tunnels on Claude Platform, the research preview for reaching private Model Context Protocol (MCP) servers. One is the proxy, Anthropic's routing component. The other is cloudflared, Cloudflare's open-source tunnel connector, which opens outbound-only connections to the tunnel edge and brings encrypted traffic from Anthropic to the proxy.